During code review for a chess coaching app, a reviewer flags what looks like a copy-and-paste slip: the Python dictionary that sends a board photo to Claude contains the key `type` twice. She suggests deleting one.

Both keys belong there, because in the Claude Messages API they sit at different levels and answer different questions:

```python
board_photo = {
    "type": "image",
    "source": {"type": "url", "url": "https://example.com/board.jpg"},
}
```

The outer `type` labels the content block, meaning one item in a message's `content` list. For a picture its value is `"image"`, just as a written question uses `"text"`. The inner `type` lives inside `source` and says how the picture is supplied: `base64`, `url` or `file`. If the app later embeds the photo data instead of linking to it, the inner value becomes `"base64"` along with the other `source` fields, while the outer value stays `"image"`.